**Authenticating a Sign in with Claude back end without a static secret**

*I've done plenty of OAuth and assumed I'd need a client secret for auth.claude.com. Can our identity provider vouch for the server instead?*

Yes. An app using Sign in with Claude (a beta feature) can authenticate with a client assertion, which is a short-lived JSON Web Token (JWT) issued by your identity provider. The token's `aud` claim must equal the **Expected audience** displayed on your app's **Client authentication** tab. You send the JWT in the `client_assertion` field and set `client_assertion_type` to the JWT bearer identifier. In Python, a constant holds that identifier:

```python
JWT_BEARER = "urn:ietf:params:oauth:client-assertion-type:jwt-bearer"
```

The assertion goes to the token endpoint, `https://auth.claude.com/v1/oauth/token`, together with the authorization code and the PKCE code verifier.